During a rehearsal for an online town hall, Henrik notices that the meeting's row of buttons is partly cut off by the edge of the browser window.

The Zoom Meeting SDK troubleshooting guide, part of the partner-built Zoom plugin in Anthropic's `knowledge-work-plugins` repository, lists the possible cause of a cropped or off-screen toolbar: the Zoom UI exceeds the viewport, the visible area of the page. For Client View, one of the SDK's two web views, its fix pins the root container `#zmmtg-root` to the full viewport and scales it to 0.95 from the top center:

```css
#zmmtg-root {
  position: fixed !important;
  top: 0 !important;
  left: 0 !important;
  right: 0 !important;
  bottom: 0 !important;
  width: 100vw !important;
  height: 100vh !important;
  transform: scale(0.95) !important;
  transform-origin: top center !important;
}
```

Henrik adds the rule to the site's stylesheet and reloads the meeting page.